**Running long operations asynchronously in MCP**

Long-running operations in the Model Context Protocol (MCP) can be executed asynchronously with an optional extension that offers polling, input supplied mid-flight, and durable handles. It isn't Stable: it sits at the Beta stage, with the core specification (Core) as the place it is meant to end up. The repository is `modelcontextprotocol/ext-tasks`, and the extension is called MCP Tasks.